Even a team upgrading from Claude Sonnet 5.5 meets a new outcome on Claude Sonnet 5.6, and so does code from Claude Sonnet 5, Sonnet 4.6, Sonnet 4.5, Sonnet 4, Haiku 5.5 or Haiku 4.5. A request that uses structured outputs or a strict tool can, rarely, get a response that misses the schema. How you learn of it depends on the platform. On Amazon Bedrock the mismatch surfaces as an error. Otherwise the response carries a stop reason that those earlier models never send, `schema_enforcement_failed`.